**The background-agent supervisor in Claude Code**

The supervisor is a per-user process that hosts Claude Code's background agents. It starts on demand and keeps running after your shell exits. Every `claude agents`, `--bg`, and `/background` session lives under it, so a background agent doesn't run inside the terminal that dispatched it. This matters for enterprise network setup, because it changes how proxy, CA certificate, and mutual TLS configuration reaches those sessions.